`inline_agents` appears twice under `multiagent.multiagent_20261001` in the Anthropic Terraform provider's `anthropic_beta_agent` data source: once in `subagents.enabled` and once in `workflows.enabled`. It reports whether inline agents, which are Claude Managed Agents agents that are not saved, can be defined. In both places it consists of two nested blocks, `disabled` and `enabled`, and neither block has any attributes.

```
multiagent.multiagent_20261001.subagents.enabled.inline_agents   disabled, enabled
multiagent.multiagent_20261001.workflows.enabled.inline_agents   disabled, enabled
```